**Passing a status update to an agent late in a long session**

An agent 13 turns into a conversation may need a short status update without losing its cached prompt. Anthropic compared placements for 25 new tokens on a cached conversation of roughly 101,000 tokens (Messages API, 5-minute cache, October 20, 2026). In the system prompt, they forced all 101,000 tokens to be written again. Two placements read the full cache and wrote just the addition: a status line at the end of the newest user turn, and a mid-conversation system message. The result held on Claude Haiku 5.5, Claude Sonnet 5.5, Claude Opus 5.5, and Claude Fable 5.1.